**Recipe: a PHP function that stores a user's Slack tokens for Claude Managed Agents**

This helper takes a user's name, your own ID for that user and two Slack tokens, and returns the ID of a vault, the beta Managed Agents store for MCP server credentials. It needs PHP SDK 1.0.0 or later.

```php
use Anthropic\Client;

function storeSlack(Client $client, string $name, string $userId, string $access, string $refresh): string
{
    $vault = $client->beta->vaults->create(
        displayName: $name,
        metadata: ['external_user_id' => $userId],
    );

    $client->beta->vaults->credentials->create(
        vaultID: $vault->id,
        displayName: "{$name}'s Slack",
        auth: [
            'type' => 'mcp_oauth',
            'mcp_server_url' => 'https://mcp.slack.com/mcp',
            'access_token' => $access,
            'expires_at' => '2026-04-15T00:00:00Z',
            'refresh' => [
                'token_endpoint' => 'https://slack.com/api/oauth.v2.access',
                'client_id' => '1234567890.0987654321',
                'scope' => 'channels:read chat:write',
                'refresh_token' => $refresh,
                'token_endpoint_auth' => [
                    'type' => 'client_secret_post',
                    'client_secret' => 'abc123...',
                ],
            ],
        ],
    );

    return $vault->id;
}
```

Calling `storeSlack($client, 'Alice', 'usr_abc123', 'xoxp-...', 'xoxe-1-...')` produces a vault labeled `Alice` and a credential labeled `Alice's Slack`, since each object accepts its own readable `displayName`. The `metadata` array records `usr_abc123` as `external_user_id`, linking the vault to your user record, and the return value looks like "vlt_01ABC...".

In `auth`, the type `mcp_oauth` marks a credential for an OAuth-protected MCP server. It sits beside the server URL, the access token, the expiry time and the nested `refresh` array. That array names Slack's token endpoint, the client ID, the space-separated scopes and the refresh token, and it nests `token_endpoint_auth` one level deeper for the client secret. The client ID, secret and expiry shown are sample values to replace with your own.